**Advisor tool results depend on the task and the capability gap**

The advisor tool (beta, Claude API) pairs an executor model, which does the task, with a higher-intelligence advisor model, which provides strategic guidance. Its results are task-dependent, so developers should evaluate it on their own workload. The size of the gain also depends on how far apart the two models are: the benefit shrinks as the executor's own capability approaches the advisor's.